**Why "Continue without a limit" is missing on an unpublished app**

A test user opens the approval page of an unpublished Linked billing app and finds the amount field starting at $50 USD, with no **Continue without a limit** option. A monthly spend cap is required and can't exceed $50 USD, and anyone who isn't a test user is refused. This happens even when Anthropic invoices the app owner for API usage and the owner buys no prepaid credits. In the Claude Platform OAuth beta, the differences for invoiced billing begin after testing, so these are the ordinary testing cap rules.